**Q: I check for `tool_use` and `end_turn` first and deal with paused turns last in my Python Claude API loop. Good order?**

**A:** Flip it. A dedicated block for `pause_turn` (the stop reason returned when the server-side tool loop reaches its iteration limit) goes right after every request, before any other `stop_reason` check:

```python
for _ in range(5):
    if response.stop_reason != "pause_turn":
        break
    messages.append({"role": "assistant", "content": response.content})
    # once a response has a container, also pass container=<last container.id>
    response = client.messages.create(
        model="claude-opus-5-6", max_tokens=16000, messages=messages, tools=tools
    )
if response.stop_reason == "pause_turn":
    raise RuntimeError("giving up: turn still paused after 5 resumes")
```

The `range(5)` prevents an infinite loop, the append preserves the paused content unchanged, and no user message is added. A loop that already appends and resends on `pause_turn` can skip this block but should still cap its resumes.